**I upload each diagram once with the Files API and reuse its ID. Will that pattern carry over to every cloud that offers Claude?**

No. Three platforms accept images for Claude vision only as base64-encoded data placed in the request:

- Amazon Bedrock
- Amazon Bedrock (bedrock-runtime)
- Claude Models on Google Cloud (Google managed)

On those three, an `image` content block can't point to a `file_id` (the identifier that the Files API returns), and it can't point to an image URL either. Your code has to encode the diagram as base64 and embed it in the request body. On both Bedrock platforms, keep each image in a Messages API request within 5 MB, measured after encoding. All three platforms also have a lower request size limit.